**Secrets Manager through the Agent Proxy's identity?**

*Self-hosted Agent Proxy, `aws_credentials` entry. OK to add Secrets Manager and KMS to its hosts?*

Leave them out. Calls through an `aws_credentials` entry, or a `gcp_access_token` entry on Google Cloud, run as the proxy's own cloud identity, so a session reaching a secret store could read the proxy's cloud secrets. The entry's `allowed_hosts`, which lists where the identity may be used, must not include secret and key stores.

On AWS, examples are Secrets Manager, Systems Manager, and KMS. On Google Cloud, examples are Secret Manager, Parameter Manager, and Cloud KMS. The rule holds even when you set `SELF_HOSTED_AGENT_PROXY_BLOCK_DANGEROUS_CLOUD_CALLS`, including with its `secrets` type, because the blocks from that variable are best effort.